Having just moved a large policy manual out of every prompt, the engineer on an airline crew-scheduling helper wants to write "done, saves money" in the ticket and close it.

Under the Claude API cost-optimization workflow, that claim needs more behind it. A lever is tagged *applied and measured* only where the measurement runs were approved. The engineer first gets that approval, placing the request as a measurement budget ask in the report's last section if it is still outstanding.

Once the runs finish, the result has two parts: expected versus measured cost per task, and whether the pass rate held. Both matter for this lever, since moving a reference document behind a tool or skill can produce misses on cases that hinge on rules the model has to go looking for. Without approved runs, the change remains a proposal.